**I keep reaching for an `api_key` field in the JSON body when I call Voyage AI embeddings with curl. Where does the key really go?**

It goes in a header. The Atlas Embedding and Reranking API takes your MongoDB Atlas model API key as a bearer token in `Authorization`. In this request the body carries the texts, the model name and the input type:

```bash
curl https://ai.mongodb.com/v1/embeddings \
  -H "Content-Type: application/json" \
  -H "Authorization: Bearer $VOYAGE_API_KEY" \
  -d '{
    "input": ["Sample text 1", "Sample text 2"],
    "model": "voyage-4",
    "input_type": "document"
  }'
```

The shell fills in `$VOYAGE_API_KEY` from an environment variable that you export first. This call embeds two strings with `voyage-4`. If your Atlas key is scoped to a geography, send the request to that geography's endpoint instead of `ai.mongodb.com`.